Tools stay on the request when a Claude conversation is summarized, because an on-demand compaction request (beta header `compact-2026-09-04`) uses the same system prompt and tools as the rest of the conversation. The model can therefore call one and produce no summary. Guard against this in any prompt you write: state what must be preserved, then add a line such as "Do not call tools; respond with the summary text only." That text belongs in the `instructions` field of `compaction`, and resending with it is the fix when the response stops with `"tool_use"`.